The canva-creator skill, part of Anthropic's Small Business plugin in the anthropics/knowledge-work-plugins repository, turns an approved content brief into a campaign with Canva designs, copy, and HubSpot social staging. It describes the connectors it names as "the tested paths, not a wall." When a business owner wants the campaign flow to use a tool that isn't connected or isn't listed, the skill instructs Claude to offer the `build-connector` skill.